**SEP-2567 on the survival of session-scoped state**

SEP-2567, a Model Context Protocol (MCP) proposal created 2026-03-11, found that application state scoped to a session, such as a shopping cart or a browser instance, often did not survive. It listed three cases:

- With a client that opens a session per tool call, the state is destroyed before the next call.
- With a client that opens a session per app launch, the state is shared across every conversation in the window and then lost on restart.
- With any client that does not resume sessions, the state is gone when the app restarts.